**Catching a stale export file**

An integration that depends on a regularly exported file can fail quietly, with the last file still in place after new ones have stopped arriving. File age is the signal to look at: when it exceeds the interval at which the export is expected, the owner should be told. Anthropic's Small Business plugin gives Claude this instruction in the build-connector skill, as part of its guidance on avoiding silent failure.